A department head will be handing generated plans to several colleagues and wants to tell them where to find things on the page. She needs to know the fixed layout.

The `k12-lesson-differentiation` skill in anthropics/k12-teacher-skills outlines it in its math reference. The teacher plan is titled `# Differentiation Plan: [Lesson Title]` and opens with a header giving the standard verbatim, the grade, the duration in minutes, the curriculum (IM, meaning Illustrative Mathematics, or General), and the learner needs.

The headings then come in this order:

1. Learning Objective
2. Differentiation Overview
3. Tier Design
4. Formative Check
5. Anchor Activity
6. Flexible Grouping
7. Why this works (1)
8. Why this works (2)
9. Next Steps

Her colleagues can look near the top for the goal and the tier table, and at the end for grouping, rationale and follow-up moves.